**Q: Should I set the `thread` field on my Messages API requests myself, or is there something higher-level?**

Prefer the SDK's thread helper, for example `client.beta.messages.thread(...)` in the Python and TypeScript SDKs. Message threads are a beta feature of the Claude Messages API that lets later requests send only new messages, and the helper takes care of the routine work:

- It attaches the `message-threads-2026-08-12` beta header.
- It creates the thread when you send the first turn.
- It omits `system` and `tools` from continue requests, where they would cause a 400.
- It holds the full conversation in memory.

The helper needs a recent release, such as Python `anthropic` 2.2.0 or TypeScript `@anthropic-ai/sdk` 1.2.0 or later.